An agricultural-tech founder wants to review the plan before anything is created, and he wants to learn the platform's actual vocabulary while doing it. The launch-your-agent skill (anthropics/launch-your-agent, for Claude Code) keeps the real names of Claude Managed Agents (CMA) primitives: Outcome instead of "definition of done", Deployment instead of "schedule", along with Vault, Memory store and Evals. Each term gets a plain gloss on first use. Before building, the skill reads the plan back as a "CMA-shaped brief" with three parts: a primitives table, a v1/v2 section listing later versions, and an eval table. He approves the brief through AskUserQuestion, the menu-style prompt the skill uses for choices, and the build follows from there.